A support bot built on the Claude API may send almost the same system prompt to all of its customers and still see no prompt-cache sharing between them. Prompt caching needs a byte-identical prefix, and two silent invalidators commonly prevent it. One is an f-string that writes a user ID or session ID into the system prompt, creating a per-user prefix. The other is a conditional section, `if flag: system += ...`, which makes every flag combination a separate prefix.

```python
system = f"You are helping user {user_id}.\n" + shared_instructions
```